Zoom AI Services Scribe, the transcription service covered by the `scribe` skill in the Zoom plugin for Claude, does not expose a documented real-time streaming API surface. For that reason the skill tells Claude to send certain requests elsewhere. If a user asks for actual live stream ingestion, low-latency continuous media or server-push media transport, Claude should route to the plugin's `rtms` skill instead.